After adding an early reminder to seek guidance, the developer of a database-tuning agent notices that the model now asks for advice before reading the schema or the slow queries. The agent uses the advisor tool (beta on the Claude Messages API, header `advisor-tool-2026-03-01`), where an executor model consults a stronger advisor model that reads the conversation.

That reminder, the mid-conversation nudge, can trigger a call before the executor has read the problem or gathered context, and the early call can displace a better-timed one. Measure first: without the nudge, record the turn at which a `server_tool_use` block named `advisor` first appears. If the executor already calls reliably, typically starting at turn N, set `NUDGE_TURN` (the assistant turn that the reminder precedes) greater than N. For an agent that usually first calls at turn 4, the Python loop could use:

```python
NUDGE_TURN = 5
```